**Copying an old snippet that reserves tokens for reasoning**

*A tutorial I saved sets `budget_tokens`. Can I keep that field and just switch the type to adaptive?*

No, drop it. Adaptive thinking takes no `budget_tokens`. Instead of a fixed allowance, Claude determines for each request whether to think and for how long. The `thinking` setting in a Messages API request is only this:

```json
{"thinking": {"type": "adaptive"}}
```

If your application already depends on a fixed budget, follow the extended thinking migration guide to move that code over. To influence depth afterward, use effort as the main control, from `low` up to `max`, and add prompt guidance if Claude still thinks too much or too little at the level you chose.